**I resumed a Claude Code conversation in one terminal, then tried to open the same session from agent view and got `Can't open — this session is running in`. Is something broken?**

Nothing is broken. The message means another process on your machine has the stopped session's saved conversation open, so neither agent view (`claude agents`, in research preview) nor `claude attach` will open it. Typical holders are a `claude -p` run or a terminal where you resumed the conversation, which matches your case. The simplest fix is to continue the conversation where it's already running. If you'd prefer to use agent view, exit that other process or let it finish, then open the session again.